A startup founder told Claude Code, running in a repeating loop, to "Build a todo API and make it good." She now wonders how anyone, including the agent, could tell when that job is finished.

The README of the Ralph Loop plugin uses that very sentence as its bad example. It names four prompt-writing best practices: clear completion criteria, incremental goals, self-correction and escape hatches. Her problem falls under the first, and the README's fix replaces "make it good" with checkable conditions:

```markdown
Build a REST API for todos.

When complete:
- All CRUD endpoints working
- Input validation in place
- Tests passing (coverage > 80%)
- README with API docs
- Output: <promise>COMPLETE</promise>
```

The last line is the completion promise, the phrase that signals the loop is done when `/ralph-loop` is run with `--completion-promise "COMPLETE"`.